Delete file takes the current ID of an attachment when the attachment belongs to a project in claude.ai's new projects experience (`is_coordinated: true`). In these projects each save gives a file a new ID, and List project attachments returns the current one. Export the file before calling this Compliance API endpoint (Claude Enterprise only) if it must be kept, because the delete is permanent. After success, the API stops returning the attachment and the stored content is then erased. Some content can remain, such as the file a user originally uploaded, of which the project held its own copy.